Someone who wants Claude to draw on peer-reviewed scientific literature can find a connector for that purpose in the Claude marketplace. The listing appears under the tagline "Explore scientific research" and belongs to Consensus. It describes Consensus as the link between Claude and that literature, covering studies on scientific, medical, health, and social-science questions.